Compliance settings can block a claude.ai feature that the plan would otherwise allow. Connecting private Model Context Protocol (MCP) servers to claude.ai through MCP tunnels requires the Claude Enterprise plan and access granted by Anthropic, yet certain compliance configurations make tunnels unavailable regardless. Checking the organization's configuration before planning a tunnel install therefore tells you early whether the project can go ahead. One configuration that excludes MCP tunnels is the HIPAA configuration; it's an example, and it is not the only such case.